**swift-lsp: supported file extension**

The swift-lsp plugin for Claude Code supports files with the `.swift` extension, and that is the only entry in its list of supported extensions. swift-lsp is Anthropic's plugin that brings the Swift language server, SourceKit-LSP, to Claude Code so that Swift projects get code intelligence. It is published in the `/plugins` folder of the `anthropics/claude-plugins-official` repository on GitHub.